**Event ids in Managed Agents: one field, two jobs (Java SDK)**

Every event in a Managed Agents session has an `id`, and Java client code uses it for two unrelated tasks. Managed Agents calls live under the SDK's `client.beta()` namespace.

Session events come in many variants, such as agent messages, tool calls and status changes. The `id` is a cross-variant field, and Java code reads it from the event's raw JSON:

```java
import com.anthropic.core.JsonValue;
import java.util.HashSet;
import java.util.Map;
import java.util.Optional;

var seenEventIds = new HashSet<String>();
for (var past : client.beta().sessions().events().list(session.id()).autoPager()) {
    Optional<Map<String, JsonValue>> obj = past._json().orElseThrow().asObject();
    seenEventIds.add(obj.orElseThrow().get("id").asStringOrThrow());
}
```

*Job one: recognising repeats.* A client that reconnects mid-session runs the loop above while its new stream is already open, filling a single `HashSet<String>` with the ids of past events. The live loop then offers each streamed event's id to that same set. `seenEventIds.add(id)` returns false for an id that is already present, and the loop responds with `continue`. The `list(session.id()).autoPager()` call that supplies this history is also the call used for plain polling of a session's events.

*Job two: pointing at a call.* When the agent invokes a custom tool, meaning a tool that your own code runs, the session emits an `agent.custom_tool_use` event. That event's id, a string such as `"sevt_abc123"`, is what goes into `.customToolUseId(...)` on the result you send back. Holding the id does not mean that you may answer. Look at the event's `evaluated_permission` first: a result goes out only for a call that is not `deny`, and a call marked `ask` has to be confirmed before the tool runs.